How is an interactive app over the Model Context Protocol (MCP) declared, how does it initialize, how is it persisted, and how is it torn down? Those questions, together with the way UI resources are declared and the tool metadata involved, are treated as a single topic in the MCP Apps extension. The topic is named App Lifecycle, and it falls within the scope of the MCP Apps Working Group.